The Claude sign-in button is how a developer offers Sign in with Claude (beta) from their own product. It goes on the product's login page. Each click starts three actions by the developer's app. The app sends the user to Claude, exchanges the code that comes back for an ID token, and then finds the user's account or creates one.